Knowing the moment screen sharing begins or ends, in a Windows app on the Zoom Meeting SDK, calls for an event listener on the share controller. The share capture example in the partner-built Zoom plugin (Anthropic's knowledge-work-plugins repository) writes such a listener as a class named `MeetingShareCtrlEventListener`, whose header file brings in the sharing interface:

```cpp
#include <meeting_service_components/meeting_sharing_interface.h>
```

The base class that the listener inherits from is `ZOOMSDK::IMeetingShareCtrlEvent`.